Cumulative token totals in the Claude Messages API come in four fields. Input tokens read from the cache appear in `cache_read_input_tokens`, those spent creating the cache entry in `cache_creation_input_tokens`, and input tokens used in `input_tokens`. Code that reads these three should allow for null, and their minimum value is 0. The output total, `output_tokens`, is typed as a number and is never null. All four belong to the `MessageDeltaUsage` object.